After installing a plugin named `my-plugin` in Claude Code, a database administrator got a new MCP server called `database-tools`. He wants all of its tools pre-approved, and his first attempt used only the short server name.

Claude Code permission rules spell the server name the way it appears in that server's tool names. When a plugin provides the MCP server, that spelling is the plugin-scoped form, which includes the plugin's name as well as the server's. For the `database-tools` server in `my-plugin`, the rule that matches every tool is this one:

```json
{
  "permissions": {
    "allow": ["mcp__plugin_my-plugin_database-tools__*"]
  }
}
```

The name begins with `mcp__plugin_`, continues with `my-plugin`, an underscore and `database-tools`, and ends with `__*`, the wildcard for all tools of that server.